A Claude Enterprise user who holds many conversations about one client may want them grouped together, with context carried from one conversation to the next and with teammates able to share in the work. The same need arises for conversations about a single topic or a recurring workflow. The Claude feature that groups conversations this way, keeps their context and supports sharing with team members is Projects.